**Raw HTTP calls in our Claude login code: did we miss a client library?**

*I inherited a Python service that talks to `auth.claude.com` through `httpx`. Everything else we do with Claude goes through an SDK. Should I port this over?*

There's nothing to port it to. No SDK covers `auth.claude.com`, so an integration with Sign in with Claude (beta) calls it over HTTP. A Python setup with two packages, `httpx` and `authlib`, covers it, with the base URL and your redirect URI defined as constants:

```python
# Needs httpx and authlib
import httpx
from authlib.oauth2.rfc7636 import create_s256_code_challenge

AUTH = "https://auth.claude.com"
REDIRECT_URI = "https://app.example.com/claude/callback"
```

`authlib` supplies the function that hashes the PKCE code verifier into a code challenge. Replace the `app.example.com` address with your own app's redirect URI.